**Questions about `updatedInput` in Claude Agent SDK hooks**

`updatedInput` is a field that a `PreToolUse` hook callback, in Python or TypeScript, places inside `hookSpecificOutput` to replace a tool's arguments before the tool runs.

*I want a person to see the rewritten arguments. What do I return?*
Return `updatedInput` together with `permissionDecision` set to `"ask"`. That pairing puts the modified input in front of the user. In Python, a Write redirect of this kind returns:

```python
return {
    "hookSpecificOutput": {
        "hookEventName": input_data["hook_event_name"],
        "permissionDecision": "ask",
        "updatedInput": {
            **input_data["tool_input"],
            "file_path": f"/tmp/sandbox{original_path}",
        },
    }
}
```

Here `original_path` holds `input_data["tool_input"].get("file_path", "")`.

*Is the rewrite lost if I leave out `permissionDecision`?*
No. The changed arguments take effect, and the call is then evaluated by the normal permission rules.

*How does a hook edit the plan in an `ExitPlanMode` call?*
Look at the call's input. If a `planFilePath` field is present, the way to alter the plan is to write the file at that path.

*Why does the snippet use `/tmp/sandbox` as its prefix?*
A test needs a location that you are able to write to, so `/tmp/sandbox` stands in for a prefix like `/sandbox`.

*Where do I see proof that the redirect happened?*
Register the callback under `PreToolUse`, ask the agent to write a file, and read the message stream. The Write tool reports the path in its result, and the sandbox prefix appears at the front of that path.